Rereading a very large local session transcript from the start brings back messages that an earlier `order=desc` pass may already have saved. They carry an unchanged `id`, which makes `id` the key for dropping repeats. The reread on the Claude Compliance API's `GET /v1/compliance/apps/sessions/local/{session_id}/messages` (local sessions run on users' machines) omits `page` at first, sends `order=asc` or no `order`, allows 5 minutes or more per request, and ends once `next_page` comes back `null`. This procedure is the recovery from the 400 error code `transcript_page_read_limit_exceeded` on a newest-first read.